A contractor read about a token threshold for long chats and is searching for where to put it in a client's merchant assistant. The client's version runs on the Claude Agent SDK, and a second copy is deployed on Managed Agents.

He can stop looking. The anthropics/commerce-agents repository runs its agents on three paths: the Messages API, the Claude Agent SDK and Managed Agents. The field `clear_tool_results_above_tokens` addresses the Messages API runtimes, which on the Claude 5.5 models keep the stored conversation append-only and never trim it; the field turns on server-side clearing of the oldest tool results.

According to the repository's deployment guide, the Agent SDK and Managed Agents compact long sessions themselves and need nothing here. Neither of the client's deployments requires the setting.